**Newbie here. Who actually sets up request logging for Claude in Microsoft Foundry, me or Anthropic? And who can read more once it's switched on?**

You set it up. The logging services for Claude in Microsoft Foundry are Azure's, and they are configured inside your own Azure subscription. Azure Log Analytics, for instance, is the tool for querying and analyzing request/response logs.

As for visibility, switching logging on doesn't widen it. Neither Microsoft nor Anthropic gains access to your content through logging, apart from what is necessary for billing and for operating the service. Note that exception: the statement is that logging grants nothing beyond those needs, not that no access exists at all.